**Unretried 429 and 529 errors**

429 and 529 errors are transient, and an eval harness for the Claude API that does not retry them turns them into spurious failures. These failures come from the plumbing, not from the system under test. Because the errors need not fall evenly, they can drag down the apparent quality of one variant, or of runs made at one time of day.